Polling means asking the API over and over whether a session has moved on, and an SSE (server-sent events) stream means keeping a connection alive while you wait. Claude Managed Agents has a third option that requires neither. You give Anthropic the address of an HTTPS endpoint, and Anthropic POSTs to that address when a Managed Agents resource changes state. This push-style option is the Managed Agents webhook, and it suits a backend that would rather be called than keep watch.